After a trade show, Dele, who coordinates events for a packaging manufacturer, has a pile of cleanup in Zoho CRM. There are new people to enter, existing entries to correct and some stale ones to remove. He wants to know whether a connection to Claude can change data or can only look at it.

It can change data. The Zoho CRM MCP server in the Claude marketplace provides six tools for modifying records:

- Create_Records
- Update_Record
- Update_Records
- Upsert_Records
- Delete_Record
- Delete_Records

Updating and deleting each come in a singular and a plural form, while creating and upserting appear only in the plural. Dele's new entries match Create_Records, his corrections match the two update tools, and his removals match the two delete tools.